If a tool call in a Cowork or Claude Code transcript seems to end midway, size is a likely cause. Anthropic's Compliance API shortens long tool inputs and long tool result text identically for sessions on users' machines and sessions in the cloud, and a request can raise the amount to about 1 MiB each. Without one, every `tool_use` input and every `text` entry in a `tool_result` is truncated to 10,000 bytes.